`litigation-legal:chronology` and `/claim-chart` are two skills in the `litigation-legal` plugin of Anthropic's claude-for-legal repository, and the `/claim-chart` skill draws a line between their outputs. The chronology is the timeline, while the element chart is the proof matrix. They connect in practice, because an entry in the chronology often becomes the evidence cite in one of the chart's cells.